**Code review: onboarding notes for Claude Academy in Claude Code**

A teammate submitted setup notes for connecting Claude Code to Claude Academy, Anthropic's learning site. The draft pointed at the site's home page:

```
claude mcp add --transport http claude-academy https://academy.claude.com
```

**Comment 1: the URL is incomplete.** The connector is a Model Context Protocol (MCP) server whose endpoint is exactly https://academy.claude.com/mcp. A trailing slash is acceptable. The corrected command is:

```
claude mcp add --transport http claude-academy https://academy.claude.com/mcp
```

**Comment 2: add a verification step.** After the command, running `/mcp` inside Claude Code shows the server as connected.

**Comment 3: say what people get.** The server exposes four tools, all read-only: `search_academy`, `get_content`, `list_content`, and `show_content`.

**Comment 4: cover colleagues on other MCP clients.** They don't need the `claude` command. This is a standard Streamable HTTP server, and visiting https://academy.claude.com/mcp in a browser returns a ready-to-paste JSON configuration snippet.

**Comment 5: include a diagnosis for connection errors.** The same browser visit doubles as a health check. If the short JSON configuration appears, the server is up and the problem lies with the client: run `/mcp` in Claude Code, or, in a Claude chat, confirm that the connector is enabled in the tools menu. If the office network blocks academy.claude.com, the IT team has to allow it.

Approved once the URL is fixed and the steps from comments 2 through 5 are added.